**The oncall-setup skill: purpose and structure**

Anthropic's `anthropics/oncall-kit` repository on GitHub is a reference implementation for putting Claude in a team's incident channel. It is not maintained and does not accept contributions. In the kit, a skill is a markdown instruction file that tells Claude how to do one job, and the `oncall-setup` skill handles bootstrapping for a channel or repo. It discovers the available connectors, mines incident history into draft triage playbooks, interviews the human for policy, validates against held-out incidents and installs scheduled routines.

The skill applies when a user asks to "set up on-call", "bootstrap the on-call kit" or "onboard this channel", or has just installed the oncall-kit plugin. Work proceeds in five phases, each ending at a gate where Claude stops for human input. Claude is told never to run more than one phase per turn and never to activate anything before Phase 4 sign-off.

The files on disk decide which phase is current:

| State on disk | Phase |
|---|---|
| No `STACK.md` | 0, Discover |
| `STACK.md` exists, no draft references | 1, Mine |
| Drafts exist, `ONCALL.md` has unfilled `{{...}}` policy blanks | 2, Interview |
| `ONCALL.md` complete, no `eval/replay-results.md` | 3, Validate |
| Replay passed, routines not yet installed | 4, Install |

Each phase, including Phase 0, must begin with a four-line briefing that comes before any tool call. It states what happens, about how long it takes, what changes and what the gate will ask. The estimates are ~10 min for Discover, ~30–60 min of Claude's work plus ~20 min of human review for Mine, ~15 min for Interview, ~30 min for Validate and ~15 min of the human pasting routines for Install. After the briefing, Claude runs the phase, delivers the output and stops at the gate.